# Four wrong assumptions about Agent Skills at run time

Agent Skills are folders of instructions, scripts and resources that a Claude API Messages request lists in its `container` parameter. They run through the code execution tool, inside its container. The assumptions below are mistaken for both Anthropic's pre-built Skills and custom ones.

**"A Skill's script can fetch what it lacks."** The container has no network access, so external API calls are impossible. Installing a package at run time is also ruled out, and scripts are limited to the packages already installed there.

**"The next request continues in the same environment."** Each request is isolated by default. A new container is created unless the request specifies the ID of an existing one.

**"Attaching extra Skills costs nothing."** Unused Skills impact performance and should be omitted. Several Skills belong together when the job spans document types or domains: Excel data analysis feeding a PowerPoint deck, a Word report that is exported to PDF, or custom domain logic paired with document generation.

**"The Skills list has no bearing on prompt caching."** Prompt caching reuses a repeated prompt prefix, and Skills are rendered into the system prompt in a fixed order, which makes them part of that prefix. An identical list is a cache hit. Going from `[xlsx]` to `[xlsx, pptx]` is a miss. Hold both the membership and the order of the list steady across requests. Pinning custom versions helps too, because under `"latest"` a newly published version can invalidate the cached prefix if it changes the Skill's description.